Every Friday, Priyanka copies a status page from her team's Windows file share to her desktop so that Claude Code will publish it as an artifact. She is tired of the extra copy and wants Claude to publish straight from the share.

On Windows, Claude Code allows this when the share is mapped to a drive letter and that drive is passed with the `--add-dir` flag at startup. In PowerShell she runs:

```powershell
net use Z: \\server\share
claude --add-dir Z:\
```

Claude can then publish files from drive `Z:`. The timing matters. If Priyanka starts Claude Code first and adds the drive later with the `/add-dir` command, that isn't enough. The drive has to be on the command line when Claude Code launches. Without it, a `\\server\share` path is refused with `Not published: that file is on a network share`.